**Turning off ZDR for one account: always delete the mark too?**

*Writing our runbook. Draft says "end ZDR, then null out the attestation on the user profile" with no exceptions.*

Add an exception. The action that ends zero data retention (ZDR) for an end customer on the Claude Platform is that you stop sending their requests with ZDR. What happens to the eligibility mark (`efs_edc_20261119` in the profile's `policy_attestations`) depends on one question: does this end customer also have Enterprise Frontier Safeguards through you? If they do, leave the mark in place. Remove it only when they don't. Your runbook should keep that order as well, with the traffic change first, because removing the mark doesn't stop requests from going out with ZDR.